Services such as AWS, Kubernetes or Cloudflare require hundreds of distinct operations, and Anthropic says a toolset grouped around intent likely won't cover them. For these cases it advises a Model Context Protocol (MCP) server whose few tools take code. A short script written by the agent is run by the server in a sandbox against the API, and nothing but the result returns. Roughly 1K tokens and two tools, `search` and `execute`, reach ~2,500 endpoints in the server Anthropic cites as the reference, which is Cloudflare's.